To keep installs lean, a backend developer named Lena habitually tells her package manager to skip non-essential packages. After installing Claude Code this way she gets `Error: claude native binary not installed.` She has run the package's `install.cjs` script three times with no change.

Claude Code's native binary, its real executable, is delivered only as an optional dependency of the `@anthropic-ai/claude-code` npm package. With optional dependencies disabled, it is never downloaded. No JavaScript fallback exists, and `install.cjs` can't place a binary that was never downloaded.

Lena removes the flag that matches her tool:

- npm: `--omit=optional`
- pnpm: `--no-optional`
- yarn: `--ignore-optional`

She also opens `.npmrc`, npm's configuration file, and checks that it does not set `optional=false`. Then she reinstalls Claude Code.